**The isolation boundary: where Claude Code runs**

The isolation boundary is the sandbox, container, or VM that encloses an agent. Whichever technology provides it (sandbox runtime, a Docker container, gVisor, or a virtual machine), Claude Code or the Agent SDK application itself runs inside that boundary. The security controls that come with each technology, such as filesystem and network restrictions, then limit what the agent can access from its position within the boundary.